**How many keys does a multi-organization dashboard need?**

A reporting dashboard that spans Acme Engineering, Acme API, and any other organizations linked under the same parent does not need a credential per organization. The Claude Compliance API's directory endpoints, which list organizations, users, roles, and groups, return data for all the linked organizations when the request is authenticated at the parent level. What provides that reach is one Compliance Access Key that covers the parent organization.